**To take web search away from my engineering lead in Claude Managed Agents, I figured I'd have to list every other tool one by one. True?**

No. Leave the toolset on and disable the two web tools by name. In the Python SDK (the feature is in beta), the lead's `tools` argument looks like this:

```python
tools=[{"type": "agent_toolset_20260401",
        "default_config": {"permission_policy": {"type": "auto"}},
        "configs": [{"name": n, "enabled": False} for n in ("web_fetch", "web_search")]}]
```

The lead keeps the rest of `agent_toolset_20260401` and loses only `web_fetch` and `web_search`. A test-writer specialist on the same team uses identical `configs` and also states `"enabled": True` in its `default_config`:

```python
tools=[{"type": "agent_toolset_20260401",
        "default_config": {"enabled": True, "permission_policy": {"type": "auto"}},
        "configs": [{"name": n, "enabled": False} for n in ("web_fetch", "web_search")]}]
```

Each agent's tools come from its own config, so set this on every agent that should stay off the web.